Coding agents at a media company run on developers' laptops and read untrusted text all day. An infrastructure engineer worries that a hidden instruction could make an agent send data to an attacker's server.

That attack is prompt injection, and Anthropic limits its blast radius, the reach of the damage, with hard identity boundaries and remote virtual machines (VMs). Deputy CISO Jason Clinton wrote on July 21, 2026 that moving developers' coding to remote VMs was a relatively painless shift that gave more control and visibility than laptops alone.

Agent traffic on these VMs is egress-allowlisted, so outbound connections reach only approved destinations. Clinton says this matters especially when the agent reads untrusted input that can carry a prompt-injection payload. An injected instruction can't reach arbitrary internet destinations, and exfiltration paths are limited to a small set of monitored services.